**Decision guide: links and downloads in a Zoom Virtual Agent iOS app**

These questions follow the recommendations in `skills/virtual-agent/ios/troubleshooting/common-issues.md`, the iOS troubleshooting guide of the Zoom plugin for Claude. The plugin is partner-built and is kept in Anthropic's knowledge-work-plugins repository. The questions apply to an integration that shows web content in WKWebView, the iOS web view.

**Which mechanism should open a URL?**
Choose DOM links (links in the page) and `window.open`, and let the delegate drive the routing. That combination is the guide's stated preference.

**Is there still a place for the `openURL` command?**
Only as a fallback. The guide calls `openURL` deprecated and lists drift around it as a common issue, so command-based opening should not be the main path.

**What if a URL opens unexpectedly?**
Go to `decidePolicyForNavigationAction`, the method in which the app decides what to do with a navigation, and write explicit branches there.

**Do `_blank` and `window.open` need their own treatment?**
Yes. The guide says to handle the `_blank` and `window.open` paths as separate cases. This matters for an app that follows the first recommendation, since `window.open` is one of the two preferred ways to open a URL.

**What if file downloads are inconsistent?**
Look at the iOS version. File download inconsistency has its own entry in the guide, which states that download behavior via WKWebView requires iOS 14.5+ support paths.